**How to set up the Compliance API for a Claude Enterprise rollout**

The Compliance API is the record of Claude conversation content. These steps put it in place and make sure someone reads it.

1. **Schedule the work ahead of member access.** Any period in which members use Claude before recording is on leaves no content record, so finish this setup first.

2. **Have the Primary Owner enable it.** Turning on the Compliance API is that role's task.

3. **Choose the scope of each access key when you create it.** A Primary Owner can issue a key that covers every organization under the parent, or a key limited to a single child organization. A key from an Owner covers only that Owner's organization.

4. **Skip separate integration work for Cowork and Claude Code.** Coverage of both is generally available for Enterprise customers and runs on the organization's existing Compliance Access Key and settings. Cowork is covered through Claude, Claude Desktop, and Claude Mobile. Claude Code is covered through the CLI and Claude Desktop.

5. **Connect the tools you already run.** The Compliance API can be integrated with CASB (cloud access security broker), DLP (data loss prevention), eDiscovery, and SIEM (security information and event management) tools. Many vendors in those categories have built integrations on it.

6. **Route it to a reviewer.** A record that no one reviews is not actually a control. Many companies already send security logs to a SIEM or to their security tooling's central collection point, where an owner reviews them. Send the Compliance API there, and Claude becomes one more source in that existing review process.